Each day Fatima opens a list of possible name matches and new warnings about business customers, and her job is to decide which ones deserve attention first. She is checking whether Dun & Bradstreet's risk plugin for Claude has tools for this part of her routine.

The D&B Risk Analytics plugin, listed in the Claude marketplace, includes four screening tools: RAScreeningEventsTool, RAScreeningMatchesTool, RAScreeningSubjectsTool and RAScreeningAlertsTool. All four share the "RAScreening" stem and differ in the word that follows: events, matches, subjects or alerts. Alongside them sit RADnBAlertsTool and RANotificationsTool, so "Alerts" appears in two tool names, RAScreeningAlertsTool and RADnBAlertsTool. Dun & Bradstreet names both screening and alert triage among the risk workflows the plugin lets teams execute, which matches Fatima's work.